**Q: I was told bar ethics opinions basically ban generative AI tools like Claude. Is that right?**

No, according to Anthropic's June 2026 reading of the opinions, which is not legal advice. ABA Formal Op. 512 (2024) and the state and local bar opinions issued since, including those from Florida, D.C., New York City, Pennsylvania, Texas, Oregon, and Alaska, do not prohibit generative AI. They apply duties that lawyers already have: competence, confidentiality, supervision, and verification.

Anthropic sees a parallel with email and cloud storage. Regulators first worried about client confidences passing through a third party's servers. The consensus that followed, seen in ABA Formal Op. 99-413 and ABA 477R among others, allowed lawyers to use those technologies as long as they took reasonable care in choosing and supervising the vendor.